Moving a slider on a chart in Anthropic's copilot-kit-ag-ui quickstart does not start another agent turn. The Claude Managed Agent provides only the initial figures, and the browser redoes the calculation on its own. The server has nothing to compute for these tool calls either, since the displayed chart is the whole result: every `backendTools` handler passed to the AG-UI adapter disregards its input and answers with a "rendered to the user" acknowledgement. The quickstart's design notes describe tools built this way as render-only visual tools.